Half of the eight running contexts in the Zoom Apps SDK offer no Layers APIs: the main client panel (`inMainClient`), Collaborate mode (`inCollaborate`), Zoom Phone (`inPhone`) and Team Chat (`inChat`). A Zoom App in camera mode (`inCamera`) gets them for the camera only. That leaves three surfaces where the Layers APIs are marked available without that restriction, namely the meeting sidebar (`inMeeting`), the webinar sidebar (`inWebinar`) and Layers full-screen (`inImmersive`). This breakdown comes from the partner-built Zoom plugin in Anthropic's knowledge-work-plugins repository.